**Q: A colleague told me that in the Virtual Claude Workshop you build something yourself instead of only watching. Is that true, and what tools do you use?**

Your colleague has it right. Attendees of the Virtual Claude Workshop get 45 minutes to build something real for their own role, and Anthropic describes that time as hands-on from the first minute. You work with Claude, with Claude for Excel and PowerPoint, and with connectors that link Claude to other tools, namely Google Workspace, Salesforce, Slack and Jira. Should you get stuck, teams from both Anthropic and Tenex, which presents the workshop with Anthropic, are on the call to unblock you.